Abhinay Kathuria, Director of AI/ML at Zendesk, named what he considers the chief security benefit of how Zendesk deploys Claude for its custom agents. "Our most important security benefit is that Claude runs through the AWS environment we already operate and govern," he said in Anthropic's Zendesk case study. Zendesk serves Claude through Amazon Bedrock on Amazon Web Services (AWS).